**Update Workspace Member (Claude API)**

Update Workspace Member is the Claude API endpoint that changes the workspace role a user holds in a workspace. It uses the POST method, and its path identifies both the workspace and the user whose role is changing:

```
POST /v1/organizations/workspaces/{workspace_id}/members/{user_id}
```

The new role goes in the request body as `workspace_role`, and the response is a `WorkspaceMember` object.